dd-meeting-prep, a due diligence skill in Anthropic's anthropics/financial-services repository, gives Claude a workflow of five steps. Step 1, Meeting Context, gathers information about the meeting from the user. Step 2 generates the question list. Step 3, Benchmarks & Context, supplies relevant numbers for each key topic. Step 4 flags the red flags to probe. Step 5 produces the output, a one-page meeting prep document.